`tar -tf` lists the contents of an archive, and it serves as a check after copying a session's `/workspace` files on a self-hosted Claude Managed Agents server with `tar`. The listing should show the files that you expect. Also confirm that the copy itself printed no error. When unpacking the archive, use an empty folder as the destination.